Rectangles in a knitting-chart app run far past the symbols they should frame. Claude was asked for `[x1, y1, x2, y2]` boxes and returned values like `[120, 200, 180, 260]`, which the drawing code read as position, width and height.

In this format both pairs are corners. The first pair is the box's top-left corner and the second is its bottom-right corner. Claude measures them by the standard image convention: the origin `(0, 0)` sits at the top-left of the image, x grows to the right, and y grows downward. Width and height come from subtraction, as in this Python:

```python
x1, y1, x2, y2 = [120, 200, 180, 260]
width, height = x2 - x1, y2 - y1  # 60, 60
```

The prompt should spell the format out: "Return the bounding box of each symbol as `[x1, y1, x2, y2]` (top-left and bottom-right corners) in pixel coordinates."